An assistant that must report current information, draw on specialist knowledge of a field, or cite exactly where an answer came from is a good candidate for a technique that looks up material at runtime and hands it to the language model. Two things govern how well this works: the external knowledge base, and the pieces pulled from it for each query. Both need to be relevant and of good quality. The technique is called retrieval augmented generation (RAG).